**I'm new to this. When I write up a security bug for a maintainer, I assume I should open with the stack trace and let them run my script to see the problem. Is that right?**

That order runs against Anthropic's advice in "Preparing your security program for AI-accelerated offense." Anthropic says a vulnerability report should state the bug and its impact in plain language, so that the maintainer can tell what is wrong and why it matters from the first paragraph, without running anything. A working reproduction still belongs in the report, since Anthropic recommends including one, but the maintainer shouldn't have to execute it just to learn what the issue is. Lead with a clear description of the flaw and its consequence.